**What do I actually get if I add the AEO & AI Overview Optimizer plugin to Claude?**

You get a bundle of 16 Agent Skills for AEO and Google AI Overview work. The plugin comes from Automations.app and is listed in the Claude plugin marketplace, where Automations.app's listing describes the skills as evidence-based. Each skill has its own name and handles a particular job. For example, `aio-diagnosis-triage` prioritizes a specific visibility problem, `aio-answer-first-rewrite` reworks a limited page section that you supply, and `aio-attribution-verification` audits whether a captured AI Overview or AI Mode statement is supported by its linked evidence. The listing also says that the plugin is written guidance only, with no built-in network client or telemetry.